**What to tell a customer whose linked requests are refused for spending**

A useful support message asks the customer to check three things: the cap they set for the app, their organization's **Monthly spend limit**, and their credit. The developer can't narrow this down alone. A customer's cap and its usage are hidden from the app, and the refusal looks the same whichever of the three caused it. In Claude Platform's Linked billing beta, where customers pay for an app's Claude API usage, that refusal is `linked_organization_spend_limit_reached`.